A staffing firm's screening service applies per-person rules to Claude requests. Its code reads details from the `actor` object in each payload and assumes that a human user is always behind the request. A reviewer asks what happens if that assumption ever breaks.

In Inference hooks, available only to Claude Enterprise organizations, Anthropic sends request bodies called frames to an AI security server for an allow or deny verdict. The `actor` in a frame is a union discriminated on `type`. Today `"user"` is the sole kind sent, but servers must tolerate new `actor.type` values, and a future kind promises nothing beyond the `type` field.

The service should branch on `actor.type` first and read user details only for `"user"`. For other kinds it should skip the per-person lookup and still return a verdict. Labels work similarly: on a label of unrecognized type, only `type` is sure to be there.